**`ZoomRateLimitedQueue`**

`ZoomRateLimitedQueue` is the class behind Strategy 3, the request queue, in the rate-limiting guide of the partner-built Zoom plugin in Anthropic's knowledge-work-plugins repository. It is meant for high-volume applications that make many concurrent Zoom API requests. The constructor's `requestsPerSecond`, default 10, is stored as `maxConcurrent`, the cap on requests running at once. The second argument, `minDelayMs`, defaults to 100 and sets the pause after each dispatched request as well as the pause while every slot is busy.

```javascript
constructor(requestsPerSecond = 10, minDelayMs = 100) {
  this.queue = [];
  this.running = 0;
  this.maxConcurrent = requestsPerSecond;
  this.minDelayMs = minDelayMs;
  this.processing = false;
}
```